An Enterprise plan organization that wants daily numbers on how often each plugin is installed and invoked in Claude Code and Cowork can get them from the Analytics API, with grouping by RBAC group or by user. One row in the results, `third-party`, is an aggregate: it holds the activity that arrived at Anthropic with no plugin name attached. The request is:

```
GET /v1/organizations/analytics/plugins
```